An Agent Battle event server (anthropics/cwc-workshops) deployed to Fly.io is announced to participants through the repo's `.env.event` file. The host adds this line and pushes:

```bash
EVENT_URL='https://<app-name>.fly.dev'
```

From then on the URL never changes, and the board snapshot lives on the Fly volume. The two generated keys go to different places. `WORKSHOP_KEY`, the bots' shared secret, is written into `.env.event` as `LEADERBOARD_KEY` for participants, while `ADMIN_KEY`, the facilitator key, stays with the presenter.